**`content_block_stop` is the moment to parse**

`content_block_stop` is the Claude Messages API streaming event that closes a content block, and in manual tool input assembly it signals when to parse. Two steps come before it. On `content_block_start` with `type: "tool_use"`, create an empty string:

```python
input_json = ""
```

For every `content_block_delta` with `type: "input_json_delta"`, append the fragment:

```python
input_json += event.delta.partial_json
```

Once `content_block_stop` arrives, parse `input_json`. Put a guard around that parse, because the accumulated string might not be valid JSON; fine-grained tool streaming (`eager_input_streaming`) sends fragments that the server has not validated.